**The body of `prompt.md` in an eval case**

The body of `prompt.md` is the message Claude receives in each run of a Claude Code plugin eval case. Write a request that one of the plugin's skills should handle, worded as a user would type it and without naming the skill. For a skill that drafts commit messages, the body could read:

```markdown
Write me a commit message for this change: I renamed getUser to fetchUser and updated the three call sites.
```